**Q: As far as I know, a Claude Code plugin marketplace entry can't be locked to one exact revision of a plugin. Am I stuck with that?**

No, exact versions are possible. Claude Code 2.1.14 added support for pinning plugins to specific git commit SHAs, the hashes that identify individual commits. Pinning to a SHA allows a marketplace entry to install an exact version of the plugin.

That release made a second plugin change as well. It added search to the installed plugins list, where you type to filter the plugins by name or by description.